**Q: Who do I contact at MCP about an antitrust concern?**

Send an email to antitrust@modelcontextprotocol.io and reference "Antitrust Policy" in the subject line. That is how you reach the Model Context Protocol (MCP) project on matters addressed by its Antitrust Policy. The header of such a message can look like this:

```
To: antitrust@modelcontextprotocol.io
Subject: Antitrust Policy
```

The address reaches the MCP project itself. For specific legal questions, the policy says participants should contact their own legal counsel, since it provides only general guidance on complying with antitrust law.